`computer_use/tools/computer.py` holds the `computer` tool's name, description and JSON schema in the computer-use-best-practices demo, a reference implementation in Anthropic's anthropics/claude-quickstarts repository. By default the demo defines every tool explicitly in this manner, so a developer can read and edit exactly what the model sees, with no server-side defaults in the way. The README names the trade-off as safety classifier coverage: the explicit definition forgoes the Claude API's computer-use-specific safety classifiers.